Skiers text a resort's help line to ask which lifts are open, and they expect an answer before the chair arrives. The developer behind the line is preparing a move to Claude Sonnet 5.6 and wants to protect both the reply time and the monthly bill.

Claude Sonnet 5.6 always thinks, meaning it reasons before it responds, and no request setting switches that off. The thinking can add cost and latency. The control that limits both is effort, which a Claude API request sets in `output_config.effort`. For a migration to Claude Sonnet 5.6, the level to begin with is `low`:

```json
{
  "output_config": {"effort": "low"}
}
```

The developer leaves `thinking` out of the request. Carrying over `"between_tools"`, the off setting of Claude Sonnet 5.5, would return a 400 error on Claude Sonnet 5.6.